**The `type` field on response content blocks**

Each block in a Claude Messages API response's `content` array has a `type`, and that field is the reliable way to find the text. With `claude-opus-5-6`, a `thinking` block may come first, or Claude might skip thinking on a simple question and return only a `text` block. After locating it, trim the whitespace and compare it with the allowed values. In this Python code, `message` is the response to a question with options A, B and C:

```python
answer = next(
    (block.text.strip() for block in message.content if block.type == "text"), None
)
if answer not in ("A", "B", "C"):
    raise ValueError(f"Unexpected answer: {answer}")
print(answer)
```